**Sending a PDF to Claude**

To ask Claude for the key findings in a PDF, include the PDF in the Claude API message as a document block. When the file itself goes in the request as base64 (the file written as text), `media_type` must be `application/pdf`. A URL or a Files API file ID in the block's `source` works as well. This Python example uses base64:

```python
import base64

with open("model-card.pdf", "rb") as f:
    pdf_data = base64.standard_b64encode(f.read()).decode("utf-8")

content = [
    {
        "type": "document",
        "source": {
            "type": "base64",
            "media_type": "application/pdf",
            "data": pdf_data,
        },
    },
    {"type": "text", "text": "What are the key findings in this document?"},
]
```